**What to collect before publishing Meta ads with the QuickDesign CLI**

Publishing from QuickDesign to Meta begins with gathering identifiers. An ad account id (`ad_account_id`, shaped like `act_…`) is needed, along with a `page_id`, without which the publish command cannot run. A pixel is optional. The user also chooses designs from their own QuickDesign library. Each item has its own lookup command in the CLI:

```bash
quickdesign meta accounts --human          # → ad_account_id (act_…)
quickdesign meta pages --human             # → page_id (required for publish)
quickdesign meta pixels --account act_X    # optional
quickdesign design list --limit 20         # designs in the library
```